**My Cloud KMS key appears in the Encryption keys list on Claude Platform, so it passed the check, right?**

Being listed shows that the key was added. Checking it is the next step, and you start it yourself. In the Claude Console's **Encryption keys** list on the Data retention page, click **Verify** next to your customer-managed encryption key (CMEK).

A passing check shows **Connected**. A failing one shows **Connection failed**, and you should troubleshoot before going further. One known cause is a Google Cloud KMS key that lacks the label `anthropic-org-<ORGANIZATION_UUID>` set to `true`, with the organization ID in lowercase. Verify before you attach the key to a workspace, because attaching is permanent.